**I've built a few Claude Code plugin agents, and one keeps getting invoked for jobs it can't do. My instinct is that I need to pile on more scenarios. Is that the recommended fix?**

It isn't. The plugin-dev agent triggering guide recommends adding or expanding scenarios for a different problem, an agent that fails to trigger at all. For an agent that triggers in the wrong scenarios, it lists a single check: whether the scenarios in the agent body match the agent's actual capabilities. Those scenarios are the prose bullets under the "When to invoke" heading. Where they describe work the agent doesn't perform, the guide's fix is to rewrite them so that they match what the agent actually does.